Deleting a record, recording a payment or moving a payment has to be done directly in MyCase, 8am's legal practice management software, because none of these is possible through Claude. These are stated limitations of the 8am MyCase plugin, the Claude marketplace connection that otherwise lets attorneys and staff look up practice data and, on the Advanced MyCase plan, add and update records.